Lucía installed Claude Code with Homebrew and keeps discovering, weeks late, that she is several versions behind her coworkers at the design agency. Her fix so far is a calendar reminder to run the upgrade by hand on Mondays.

She can drop the reminder. Claude Code 2.1.129, released May 6, 2026, added the `CLAUDE_CODE_PACKAGE_MANAGER_AUTO_UPDATE` environment variable. When it is set on a Homebrew or WinGet installation, Claude Code runs the upgrade command in the background and prompts to restart. Those two package managers are the ones it covers, so a colleague who installed through WinGet can use it as well. Lucía upgrades manually once more if `claude --version` reports something older than 2.1.129, sets the variable in her environment, and restarts Claude Code when it prompts her.